**Q: We've disabled WebFetch in Claude Desktop. `api.anthropic.com` vanished from the Firewall allowlist in Setup, though I never turned on the preflight skip. Bug?**

That behaviour arrived in Claude Desktop v6.6395.0 (2026-11-17). From that release, where the managed key `disabledBuiltinTools` listed `WebFetch`, Code sessions skipped the WebFetch domain check, whatever `skipWebFetchPreflight` said. Setup's Firewall allowlist then no longer listed `api.anthropic.com` as needed for that check.

The condition was that `WebFetch` appeared in `disabledBuiltinTools`, and the skip was described for Code sessions. The allowlist change concerned only the WebFetch domain check as a reason to list that host.